A tool call in Claude tool use is a structured request emitted by the model, not an action that the model performs. Either the application's code or Anthropic's servers carry out the operation, and the result then flows back into the conversation. With client-executed tools (user-defined tools and Anthropic-schema tools), the application does the running. Each such call is a round trip between model and application, inside a loop that the application has to drive.